**Where is the switch to stop tokenless billing?**

*I want my operator service account to stop billing Linked billing customers without their access tokens. Where's that setting, and can I undo it?*

The behavior you're disabling is operator-only authentication, and the switch is in the Claude Console:

1. Go to your app's **Client authentication** tab.
2. Find **Disable operator-only tokenless authentication** under the operator service account and turn it on.
3. Confirm in the dialog box.

In the API, the setting is named `disable_operator_only_auth`. Note the direction: setting on means operator-only authentication off. It's reversible, and switching that same setting off brings back the default. The feature belongs to Claude Platform OAuth, which is in beta.